A data engineer at a sports-apparel brand plans to smooth a kinked trend line. The idea is to re-download November's Claude usage once the counting change settles, and to tag every chat as "old method" or "new method".

Neither step works. On November 20, 2026, the Claude Enterprise Analytics API began a gradual rollout of a new rule for when a chat in Chat and Cowork unified counts as a session. The API did not show which rule a given chat followed, so there was no field to build the tag from. Activity from before the change reached a chat was not recounted, so a fresh download would not restate it under the new rule.

A workable approach is to annotate the chart from November 20, 2026 and treat session figures from the rollout as a possible mix of both rules.